An IT administrator at a design studio is asked why the team's AI application interrupts installs with a pop-up, and whether the pop-up protects anything. The application is a Model Context Protocol (MCP) client, and the pop-up is the consent dialog described in SEP-1024, a Final MCP proposal created 2025-07-22. That dialog appears before a one-click setup runs any command for a local MCP server. SEP-1024 credits it with addressing four threats: arbitrary code execution, social engineering, supply chain attacks, and privilege escalation. The administrator can give staff that list, along with the caveat that SEP-1024 admits risks remain even with these controls in place. SEP-1024 records the design as accepted and leaves out later protocol changes, so the current MCP specification is where the binding requirements are found.